An attorney juggling several separate engagements wants each contract review to use that engagement's notes and to be saved where she can find it later. With matter workspaces enabled in the practice-level CLAUDE.md, the vendor-agreement-review skill in Anthropic's commercial-legal plugin (repository anthropics/claude-for-legal) gives Claude three instructions. It is to load the active matter's `matter.md` for matter-specific context and overrides. It is to write outputs to that matter's folder, where `<matter-slug>` is the matter's identifier:

```
~/.claude/plugins/config/claude-for-legal/commercial-legal/matters/<matter-slug>/
```

And it is never to read another matter's files unless `Cross-matter context` is `on`. If she wants a review to draw on a second matter's files, that setting has to be on. These rules apply only when workspaces are enabled, and they are disabled by default for in-house users.